An organization with more than 20 of its own Amazon S3 buckets under the Enterprise Frontier Safeguards beta won't see them all in a default listing, because each page stops at 20, ordered from newest to oldest. It can request up to 1,000 per page through `?limit=`, or send the response's `next_page` back in `?page=`. Both parameters belong to the Admin API's `GET /v1/organizations/external_storage`.

```
GET /v1/organizations/external_storage?page=<next_page>
```